To keep a Zoom App from breaking when someone opens it in an ordinary browser, a developer needs a fallback UI. The presence of `window.zoomSdk` does not show that the app is inside Zoom: the object exists in a regular browser too, and the failure comes when `sdk.config()` throws, because the Zoom Apps SDK only functions within the Zoom client. The Zoom plugin's zoom-apps-sdk skill therefore says to always use try/catch and to set a timeout of 3 seconds against the SDK hanging. Its CDN example, where `sdk` holds `window.zoomSdk`, `init()` calls `sdk.config()` and `showDemoMode()` renders the fallback, ends with:

```javascript
document.addEventListener('DOMContentLoaded', () => {
  init();
  setTimeout(() => { if (!sdk) showDemoMode(); }, 3000);
});
```